**One result for the model and for application code**

A tool on a Model Context Protocol (MCP) server can have two readers: the language model, which reads text, and application code, which needs predictable JSON. The Python weather server from the MCP tutorial (version 2026-07-28) serves both by sending each result twice. Readable text goes in `content`. An identical set of data, shaped to match the tool's output schema, goes in `structured_content`. For `get_forecast`, the text lists each forecast period while the JSON follows the `Forecast` model.

```python
return CallToolResult(
    content=[TextContent(type="text", text="\n---\n".join(format_period(period) for period in forecast.periods))],
    structured_content=forecast.model_dump(mode="json"),
)
```

Here `format_period` is a helper that turns one period into lines of text.